**Rejecting hour 99 in a Python MCP tool**

An hour of 99 is a valid integer, so a room booking tool declared with `hour: int` lets it through. Type hints in the MCP Python SDK confirm the type and nothing about the value. To restrict what Claude can send to the hours 0 through 23, replace the bare hint with one that carries a lower and an upper bound:

```python
async def book_room(
    room_id: int, day: date, hour: Annotated[int, Field(ge=0, le=23)]
) -> dict[str, Any]:
```

Here `ge` sets the lowest allowed value and `le` the highest. `Annotated` is imported from `typing`, and `Field` comes from `pydantic`.